# Why trade-study weights deserve suspicion

A trade study compares design options by scoring each one against several criteria, such as cost or mass, multiplying the scores by criterion weights, and adding them into a weighted total. The trade-study-report skill in the Claude for Manufacturing plugin, published in the GitHub repository anthropics/claude-plugins-official, treats that total with caution.

The skill's argument begins with where the numbers come from. A weighted total looks objective, but it is arithmetic performed on figures that someone typed in. The weights in particular are, in the skill's words, "a judgment call dressed up as a fact." Somebody in a room decided that cost was 30% and weight was 25%, and a different reasonable person in that room might have said 28 and 27.

It follows that a ranking which holds only at exactly the typed weights is not a finding. The skill calls such a ranking "an artifact of where the sliders happened to sit." A sensitivity analysis, which changes the weights and checks what happens to the ranking, is how a real finding is told apart from an artifact.

The variation has limits. Claude is told to move the weights across a plausible range, defined as the range that a reasonable reviewer would actually consider. The full space of every mathematically possible combination is not the target.

The skill's reference file, `sensitivity-analysis.md`, describes this step as the most valuable part of a trade study and also the most skipped. The skill requires it on every study. A ranking that looks confident does not excuse it, and neither does a shortage of time before the review.